Scrap costing basis sits outside the sensitive commercial rates in the Claude for Manufacturing `onboarding` skill: it is internal-only, but already in the ERP. When the NetSuite connector is live, Claude reads it directly at the commercial rates point of the interview. "Standard cost from NetSuite" is a method, not a rate, and the connector is the source of truth for which method the plant uses. Infor M3 does not give standard cost to the plugin, so with M3, or wherever NetSuite isn't connected, Claude asks for it as a plain non-sensitive config value and records which source supplied it.